# Code review: a cleanup script that deletes an External Key on Google Cloud

The change under review adds a shell script that calls the Claude API's Delete External Key endpoint on Google Cloud (Anthropic managed). The request in the script is:

```bash
curl https://claude.googleapis.com/v1/projects/$ANTHROPIC_GOOGLE_CLOUD_PROJECT/locations/global/claudeOrganization/invoke/v1/organizations/external_keys/$EXTERNAL_KEY_ID \
    -X DELETE \
    -H 'anthropic-version: 2026-10-21' \
    -H "Authorization: Bearer $(gcloud auth application-default print-access-token)"
```

The author's description says that the script afterwards logs the response's `id` field and prints only the HTTP status when the call fails.

**On the request: approved.** The host `claude.googleapis.com` is correct for this platform, and the Bearer token is properly obtained from `gcloud auth application-default print-access-token`.

**On logging `id`: please change.** That field is deprecated in the Delete External Key response. Log `external_key_id`, which holds the ID of the deleted External Key. The log output will not change, since the two fields always match.

**On confirming success: suggestion.** The success object has `type` equal to `"external_key_deleted"`, which the script can check before it reports the key as deleted.

**On error output: please change.** A bare status hides the reason. Print `error.details.error_code` from the response body too, because the endpoint's own codes are found there. A 400 with `external_key_in_workspace_policy`, for example, tells the operator that the organization's Workspace Policy lists the key as allowed, which blocks deleting or reconfiguring it. The script should also handle the general HTTP errors of the Claude API, which this endpoint can return as well.